Marisol, a research software engineer, has a CSV from a Vi-CELL BLU cell counter and wants the fewest lines of Python that turn it into a standardized structure.

The quick start of the instrument-data-to-allotrope skill covers this. The skill belongs to the bio-research plugin in Anthropic's anthropics/knowledge-work-plugins repository and converts instrument files to Allotrope Simple Model (ASM) format. Requirements are installed first, four packages in one command:

```bash
pip install allotropy pandas openpyxl pdfplumber --break-system-packages
```

The core conversion then uses the allotropy library:

```python
from allotropy.parser_factory import Vendor
from allotropy.to_allotrope import allotrope_from_file

asm = allotrope_from_file("instrument_data.csv", Vendor.BECKMAN_VI_CELL_BLU)
```

`Vendor` comes from `allotropy.parser_factory`, and `allotrope_from_file` comes from `allotropy.to_allotrope`. The call takes the file name and a `Vendor` value identifying the instrument, and the result is stored in `asm`. Marisol substitutes her own file name for `instrument_data.csv`.